A team lead at an events company is estimating a Windows app that needs webinars, audience questions, polls and small-group rooms. She asks whether each of these will demand its own design.

The zoom-meeting-sdk-windows skill, part of the Zoom plugin in Anthropic's knowledge-work-plugins repository, says that one pattern in the Zoom Meeting SDK for Windows works for all 35+ features. It names audio, video, chat, recording, participants, screen sharing, breakout rooms, webinars, Q&A, polling and whiteboard, plus "20+ more".

The pattern is to get a controller, implement a listener for its events, and register the listener before calling methods. `[Feature]` stands for the feature's name:

```cpp
meetingService->Get[Feature]Controller()
class MyListener : public I[Feature]Event { ... }
controller->SetEvent(listener)
```

All four items in her plan appear on the skill's list, so by its account they share this structure.